The `user` field on a Compliance API remote session (Claude Enterprise only) identifies the owner when the session belongs to a person. Ownership is exclusive: either a user or an agent owns a session, never both. A user-owned session looks like this excerpt:

```json
{
  "user": {
    "id": "user_01WxYzAbCdEfGhJkMnPqRsTu",
    "email_address": "user@example.com"
  },
  "agent_id": null,
  "started_by_user": null
}
```

The `email_address` becomes `null` when that user is no longer a member of an organization the calling key can read.